**I've had Claude transcribe recipes before. Can it go further and build something interactive, like a page where the quantities change with the number of servings?**

Yes. Claude can turn a handwritten recipe into an interactive HTML artifact, a page that you can view on any device. It can include a serving size adjuster that automatically recalculates ingredient quantities, a section with cultural context about the dish, and the original handwritten recipe image on display.

Upload the recipe photo and spell out the parts you want. One working prompt asks for an interactive recipe artifact with a serving size adjuster that dynamically scales ingredient amounts, a small "Explore the Tradition" box with buttons that fetch cultural facts when clicked, and the handwritten original shown at the end in a museum-quality frame.